The Enterprise Frontier Safeguards (EFS) setup check on Claude Platform on AWS normally relies on new objects appearing under `slab/` or `safeguards-data/slab/` in your bucket. It has an exception for shared buckets. If another workspace already sends data to the bucket you selected, new objects don't show that this workspace's bucket selection took effect. Ask your Anthropic account team before you send real traffic to the workspace. EFS is in beta.